**Q: In what order should a worker loop save Claude's reply and check why it stopped? I'm modelling mine on the orchestration mode example.**

Save first, then branch. The subagent loop in the Python example for the Claude API appends the content as an assistant message before looking at `stop_reason`, so the history is current on every path:

```python
messages.append({"role": "assistant", "content": response.content})
if response.stop_reason == "pause_turn":
    continue
if response.stop_reason != "tool_use":
    text = "".join(
        block.text for block in response.content if block.type == "text"
    )
    if response.stop_reason == "max_tokens":
        text += "\n\n(warning: subagent response was truncated at max_tokens)"
    return text
```

A `pause_turn` sends the loop straight into another request. A `tool_use` falls through to the code that runs tools. Any other reason ends the subagent with its text blocks joined, and a `max_tokens` stop adds the truncation warning to that text.